Exactly one kind of agent-written code runs within the process of a self-hosted Claude Managed Agents server. Its isolation comes from an interpreter, which denies it access to other sessions, credentials, environment variables, other programs, the network, and files. No sandbox wraps that interpreter. The code in question is the script behind dynamic workflows, a beta feature in which an agent launches many agents and merges their output.